Two of a boutique firm's clients work in the same industry, and the founding partner asks whether notes from one engagement could show up while she works on the other. The `matter-workspace` skill in the corporate-legal plugin of Anthropic's claude-for-legal repository gives each client or engagement its own workspace, and it states its aim directly: "Context from one must not leak into another." According to the skill's notes, it never reads across matters unless the `Cross-matter context` setting is `on` in the practice-level CLAUDE.md, the practice profile kept at `~/.claude/plugins/config/claude-for-legal/corporate-legal/CLAUDE.md`. To see how her setup behaves, she checks that setting. Unless it reads `on`, the skill does not read from other matters.